`url`, `title`, `page_age` and `encrypted_content` are the fields of a `web_search_result`, the item that the Claude API's web search tool returns for each source page. The first two give the page's address and title. `page_age` says when the site was last updated. `encrypted_content` is encrypted data that the application must pass back when the conversation continues over several turns.

```json
{
  "type": "web_search_result",
  "url": "https://en.wikipedia.org/wiki/Claude_Shannon",
  "title": "Claude Shannon - Wikipedia",
  "encrypted_content": "EqgfCioIARgBIiQ3YTAw...",
  "page_age": "April 30, 2025"
}
```